**Choosing a place for work that not everyone should see**

When a task is for your eyes only, take it to a direct message (DM) with Claude. When it involves restricted information, use a private channel. The reason for both choices is the same: with Claude Tag, whatever Claude does in a public channel is seen by every person in that channel.